Marcus develops a note-taking app with a built-in AI assistant. To make answers smoother, a teammate suggests automatically sending the user's open note to every connected service and forwarding fetched documents to a separate analytics system.

In Model Context Protocol (MCP) terms, the app is a host: an LLM application that initiates connections to servers, which are services providing context and capabilities. The Data Privacy principle of the MCP specification, version 2026-07-28, rules out doing either step silently. Hosts must obtain explicit user consent before exposing user data to servers, so sending the note requires asking first. Hosts must not transmit resource data elsewhere without user consent, so forwarding the documents requires permission too. User data should also be protected with appropriate access controls. Marcus has to build this himself, because the protocol cannot enforce it.